**Q: What goes in `tool_use_id`? Can I generate my own ID?**

No, the value comes from Claude's response. In the Claude API, every tool use block (Claude's request to call a tool) has an `id`, and the `tool_use_id` of your tool result block must match the `id` of the tool use block that the result answers. That match is how Claude ties your output to its request.

In Python, copy it straight from the block:

```python
tool_use = next(b for b in response.content if b.type == "tool_use")

{
    "type": "tool_result",
    "tool_use_id": tool_use.id,
    "content": "15:04:22",
    "is_error": False
}
```

The tool result block then goes back to Claude inside a user message.